Kwame is building an assistant for a furniture retailer's support desk. He wants to try his instructions with a few sample conversations included, connect an outside tool, and see the replies as he goes, before he commits anything to his application.

The place for this is the Workbench in the Anthropic Console. Anthropic describes the Workbench as an interactive environment for testing API calls. Inside it, a developer can do three things that match Kwame's needs: structure prompts effectively, incorporate examples, and integrate external tools.

So Kwame lays out his prompt in the Workbench, adds his sample conversations as examples, integrates the tool, and tests the call. Once the prompt is final, clicking "Get Code" in the Console gives him a production-ready API call.